Suppose an application changes its `system` prompt, `tools`, or earlier messages between Claude API turns. Under preserved thinking, those edits invalidate the `thinking` blocks that follow them, so a developer needs to locate each edit and repair it. Claude Code can do that work through its bundled `claude-api` Agent Skill. Start from the repository where the requests are constructed, then invoke the subcommand built for the job:

```text
/claude-api preserved-thinking-migration
```